**Catching failures that produce no result (Claude Agent SDK)**

When a connection or process fails, the Claude Agent SDK yields no result message, and code that only inspects results never learns of the problem. An exception handler around the loop catches it, as in this TypeScript example:

```typescript
try {
  for await (const message of query({ prompt: "Summarize this project" })) {
    if (message.type === "result") console.log(message.subtype);
  }
} catch (error) {
  console.log(`Session ended with an error: ${error}`);
}
```

The handler also runs after an error result has been delivered, because a single-shot `query()` throws at that point. Python's version raises instead and needs `try`/`except`.